**claude.ai plugins missing after `/login`: check the credential**

For your claude.ai plugins to sync into a Claude Code terminal session, you have to sign in with your claude.ai account. Having run `/login` may not be enough, because another credential can take the place of that sign-in for a given session, and then the plugins are neither synced nor loaded. Look for three replacements: `ANTHROPIC_AUTH_TOKEN`, `CLAUDE_CODE_OAUTH_TOKEN`, or an `apiKeyHelper` script.